**Do my normal turns need the compaction settings too?**

*I figured the beta header belongs only on the summary call, and that call can skip the system prompt.*

Anthropic's Python example of background compaction (a beta where the summary is written while the conversation continues) does neither. Both calls share the model `claude-opus-5-6`, the `system` prompt and the `compact-2026-09-04` beta:

```python
# Conversation turn
client.beta.messages.create(
    model="claude-opus-5-6",
    max_tokens=8192,
    system=SYSTEM,
    betas=["compact-2026-09-04"],
    messages=history,
)

# Compaction request
executor.submit(
    client.beta.messages.create,
    model="claude-opus-5-6",
    max_tokens=16000,
    system=SYSTEM,
    betas=["compact-2026-09-04"],
    messages=history.copy(),
    compaction={"type": "summarize"},
)
```

The settings differ in two places. `max_tokens` is 16000 for the summary and 8192 for turns, and only the summary call passes `compaction`. That call also runs through a `ThreadPoolExecutor` on a copy of the history.